# Troubleshooting: Claude Code says the variable "has no effect in this session"

**Symptom.** You launched Claude Code v2.1.311 or later in `bypassPermissions` mode with `CLAUDE_CODE_EVEN_MORE_DANGEROUSLY_SKIP_PERMISSIONS=1`, which is meant to let `rm` and `rmdir` on critical paths (such as the working directory itself) run unprompted. The startup line contains `has no effect in this session` or `has no effect on dangerous rm commands in this session`.

**Meaning.** Either wording tells you that critical-path removals get their usual prompt or denial until the session ends.

**Configuration causes to check:**

| Cause | Fix |
| :- | :- |
| A `--permission-prompt-tool` or an Agent SDK `canUseTool` callback is in use without `--permission-prompts none` | Remove the tool or callback and restart `claude` |
| A `PermissionRequest` hook exists, whatever its matcher, or a mod handles that event | Remove the hook or mod and restart `claude` |
| A deny or ask rule targets Bash, Edit or Read | Remove the rule and restart `claude` |
| `permissions.blockReadsOutsideWorkingDirectories` is on | Delete it from every settings file that sets it to `true`, then restart `claude` |
| A `PreToolUse` hook answers `ask` for a removal | Change the hook's return value |

A deny or ask rule counts whether it was present at launch or Claude Code read it partway through, and deleting it mid-session doesn't undo the effect, which is why the restart is needed. If the rule was there only to keep a tool away from Claude, the `--tools` flag does that job instead.

**Caution.** Clearing these causes removes a safety prompt for destructive deletes, and `rm -rf ~` can then run unasked. Do it only in an isolated environment whose contents you can afford to lose.